Builders who wanted to turn their ideas into projects with Claude Opus 4.8 gathered in San Francisco for a hackathon hosted by Anthropic. It took place the week before June 15, 2026, the date on which Anthropic mentioned it while introducing the winners of a different, virtual event, Built with Opus 4.7. The San Francisco gathering was named Claude Build Day.